**Limits on `claude_code.at_mention` events**

The `claude_code.at_mention` event, which Claude Code exports through OpenTelemetry when it resolves an `@`-mention, is capped for two mention types. Each time Claude Code reads a prompt, it logs no more than 100 events whose `mention_type` is `"agent"` and no more than 100 whose `mention_type` is `"mcp_resource"`. Each of the two types has its own limit. Going over a limit affects only the logging: the additional mentions resolve, but they produce no event.